**Q: Why does Claude for Outlook sometimes stop and ask permission when I ask about my email?**

Two kinds of action trigger an approval card when Claude for Outlook uses the add-in's own mailbox access. The first is searching your email by keyword or by date. The second is listing more than 25 emails from your folders within a single step.

"Step" has a specific meaning here: it is one piece of code that Claude runs. A request you type may be carried out in several steps, so the threshold of 25 is counted per step and not per request. Asking "When did we last discuss the cap with Fernwood?" involves a keyword search, so expect a prompt unless you have turned on "Always allow mailbox search" on that device.